**Which Claude Code event lists the plugins active in an organization?**

Two different questions about plugins call for two different OpenTelemetry events in Claude Code. "Was a plugin installed?" is answered by `claude_code.plugin_installed`, which marks the install action. "Which plugins are active across our fleet?" needs a record from every session, and Claude Code provides that by logging one event per enabled plugin at session start. Administrators build the inventory from that second event, `claude_code.plugin_loaded`.